**Q: I've hooked up Mailchimp, and my understanding is that the Small Business plugin can draft with it but can't actually send anything. Is that so?**

Yes. In Anthropic's Small Business plugin, Mailchimp is read-and-draft only and has no send path. Two other limits are noted in the data-sources reference of the plugin's growth-pulse skill. The first concerns Mailchimp's campaign planner, which refuses a single-campaign request and produces multi-channel plans only. The second concerns the audience list: growth-pulse tells Claude to treat the list itself as unavailable for export unless a call actually returns it.